**Q: I'm a first-time beta user. Which legal documents cover Resumable Messages?**

Two things apply together. Resumable Messages is a beta feature, so it is provided under your agreement with Anthropic and under the Beta Services section of the Service Specific Terms. The Commercial Terms of Service are an example of such an agreement; use whichever agreement you have with Anthropic.

The documents are published here:

- Commercial Terms of Service: https://www.anthropic.com/legal/commercial-terms
- Service Specific Terms: https://www.anthropic.com/legal/service-specific-terms

In the Service Specific Terms, the Beta Services section is the part that concerns Resumable Messages.